Two friends have just founded a game company and picked Xsolla for payments. One of them sits down to write integration code and realizes they have no account and no keys to authenticate with. In the Xsolla AI Toolkit, a plugin in the Claude marketplace, the skill for this stage is `merchant-setup`. It is a guide for setting up a new Xsolla merchant account and obtaining API credentials. Its description says to use it whenever a user needs to create an Xsolla Publisher Account or get API keys. Both conditions match the founders' position: the account does not yet exist and they have no keys. They would use `merchant-setup` to be guided through creating the Publisher Account and getting their API keys.